Document delivery for Claude API citations has two general forms. A document can be provided directly in the message as base64, text or a URL, or it can be uploaded through the Files API and referenced by its `file_id`. The options listed for each type are narrower:

- Plain text: inline text, or `file_id`.
- PDF: base64-encoded data, a URL, or `file_id`.

The `file_id` route is shared by plain text and PDF, and its value is the `id` that the upload returns.